The Claude Code error below appears when a streaming request fails, Claude Code retries it without streaming, and the retry comes back with an HTTP success status but a body that isn't a Claude API message:

```text
API returned an empty or malformed response (HTTP 200) — check for a proxy or gateway intercepting the request.
```

Typical bodies are an HTML error or sign-in page, nothing at all, or JSON in some other format. Usually a proxy, gateway, or network sign-in page has answered in place of the API. No further retry happens, and the turn ends.